**What sends the sample async loop to its `finally` block on a request error**

The `finally` block in the sample Python async tool loop for the Claude Messages API runs when the loop stops, and it stops the work of any tool call that is still running. A request error gets the loop there in two ways. Either the client, created with `anthropic.Anthropic(max_retries=10)`, fails on its last retry too, or the error is one that the Anthropic SDK doesn't retry. The running work is stopped in both cases.